Hermoso Ads Reporting, the Claude plugin made by Hermoso AI, carries the Verified developer tier in the Claude marketplace. Verified plugins come from developers whose identity Anthropic has verified, so the label is a statement about who made the plugin. Its listing places it under three categories: Marketing, APIs and Websites.